Selecting "Security posture" inside Organization settings brings up a comparison of the organization's Claude settings with the configuration Anthropic recommends. Organization settings itself is reached from the account menu in Claude, by choosing the "Organization settings" option there. For an organization on Claude Enterprise, this path from account menu to "Organization settings" to "Security posture" is how to reach the security center.